Straight from the browser's address bar, a developer at a moving-company dispatch service copied the page he had open and saved it as the console address of his self-hosted Claude Managed Agents server. He wanted risk detection emails to carry a link to the console, which is what `console.url` provides. The pasted value began with `http://` and ended with extra segments after the host.

Each of those is an error in the server log. `console.url is not an https URL` is fixed by using an `https` address. `console.url carries a path` is fixed by giving only the scheme, host, and port, as in this example value:

```
https://agents.example.com:8443
```

He trims the value to that shape and restarts the server.